At the end of a **Create with Claude** conversation in claude.ai or the Claude desktop app, a file card shows up. It represents a `.plugin` file holding the skills and commands that Claude wrote, along with the connectors the user picked. One step remains to get the plugin onto the user's account and into the list on the your plugins page: selecting **Save plugin** on the card.